**Claude Code hooks for finished compactions and API failures**

*I want my hook scripts to react in two cases: right after Claude Code compacts the conversation, and when a turn dies because the API returned an error. Which events do I attach to?*

Use `PostCompact` for the first case and `StopFailure` for the second. `PostCompact` fires after compaction completes, and Claude Code gained it in version 2.1.76 on March 14, 2026. `StopFailure` fires when the turn ends due to an API error, for example a rate limit or an authentication failure. It came three days later, in version 2.1.78 on March 17, 2026. If you need both hooks, 2.1.78 is the minimum, and `claude --version` shows what you are running.